An SDK-level shim is the approach that SEP-2663 (created 2026-04-27) describes for Model Context Protocol (MCP) implementations that must interoperate with two incompatible task designs: the experimental tasks feature of the `2025-11-25` release and the Tasks extension, `io.modelcontextprotocol/tasks`. The shim implements the experimental flow and the extension flow in parallel. It then dispatches between them on two inputs, the negotiated protocol version and the client capability that the peer declared. SEP-2663 offers this as an option that implementations can use.